# How to read and edit a telemetry destination's workspace list in the Claude API

The Claude API exports spans to OpenTelemetry destinations that an organization registers, called telemetry destinations. A destination whose workspace coverage is `include` or `exclude` has a workspace list. Three endpoints work on that list directly.

**Step 1: Read the current list.** Call List Telemetry Destination Workspaces. The workspaces come back with the newest entry first.

```
GET /v1/organizations/telemetry_destinations/{destination_id}/workspaces
```

**Step 2: Put a workspace on the list.** Call Add a Telemetry Destination Workspace. The workspace is named in the path, and each call adds one.

```
POST /v1/organizations/telemetry_destinations/{destination_id}/workspaces/{workspace_id}
```

**Step 3: Take a workspace off the list.** Call Remove a Telemetry Destination Workspace. The path is identical to the one for adding, and only the method changes. Each call removes one workspace.

```
DELETE /v1/organizations/telemetry_destinations/{destination_id}/workspaces/{workspace_id}
```

**Alternative: replace everything at once.** Instead of editing entry by entry, send an update to the destination itself, which can replace the whole list.

```
POST /v1/organizations/telemetry_destinations/{destination_id}
```

Whichever route you take, stay within the size limit: a workspace list holds at most 1,000 workspaces.

Check the path before sending a `DELETE`. With `/workspaces/{workspace_id}` at the end, the request removes a single workspace from the list. Without that ending, `DELETE /v1/organizations/telemetry_destinations/{destination_id}` deletes the destination and its workspace list.